**Q: Users are getting a notice in Claude Desktop that their saved Claude Console sign-in will stop working after a future update. What triggers it, and what do I change?**

That notice was added for third-party deployments in Claude Desktop v4.23118.0 (2026-11-05). It appears where a device profile sets `forceLoginOrgUUID` and the organization of the saved Claude Console sign-in is not on that list. The notice shows the ID of the organization to add. If you want that sign-in to keep working, add the ID to `forceLoginOrgUUID` in the device profile. People can dismiss the notice in the app.